A tool's schema, supplied in the `tools` array of a Claude API request, enforces the shape of what Claude sends: a `tool_use` block holding the tool name and a JSON object of arguments. That makes tool use a fit when the application needs specific fields and not prose that merely contains the information. A regex written to extract a decision from free-form model output is a clear warning sign. The decision should have been a tool call, with its structure declared in the schema.